It is time for Gustavo, a systems administrator, to refresh the encryption key behind one of his company's Anthropic Workspaces. His plan is to create a new key, point the Workspace at it and drop the old one.

That plan won't work. A Workspace's `external_key_id`, the ID of its customer-managed encryption key (CMEK) configuration, is write-once, according to the Anthropic Terraform provider's documentation for the `anthropic_workspaces` data source. After a key is attached to a Workspace, it cannot be detached or replaced. The way to get new key material is to rotate the underlying key on the cloud KMS that holds it. Gustavo does the rotation there, and the Workspace's `external_key_id` stays the same, so the data source goes on reporting the same ID as before.